**Q: Could someone walk me through one concrete tool test in the MCP Inspector? My Python server has a tool that reads documents, and I learn best from examples.**

Suppose the tool is named `read_doc_contents` and it takes a document ID. Start the inspector with `mcp dev mcp_server.py`, connect to your MCP server and open Tools. Then:

1. Select `read_doc_contents`.
2. Enter a document ID, such as "deposition.md".
3. Click "Execute Tool". That is the label in version 2 of the MCP Inspector, which `mcp dev` now starts; version 1 called it "Run Tool".

The inspector runs the tool and shows the success status along with the data it returned, which for this tool is the document's text.